**Discounted cost versus list price per user**

Comparing a user's discounted cost with list price takes two values from the same row of the legacy Claude Enterprise per-user cost report (`/v1/organizations/analytics/user_cost_report`). Neither value is in dollars: both arrive as strings counting fractional cents, in a currency that is currently always `"USD"` according to the row's `currency` field. The post-discount figure does not yet have credits applied, and it is named `amount`. The pre-discount, list-price figure is named `list_amount`.